The Claude Security plugin's continue-scan recipe, used to resume a stopped scan in Claude Code, checks the repository's commit when the run's `scan-meta.json` holds a `revision.commit`. From the `scanRoot` of the stopped `Workflow` call it runs:

```
GIT_TERMINAL_PROMPT=0 git rev-parse HEAD
```

Run there, the command reads the same git settings as the script that recorded the commit. When `pwd` does not print that folder, Claude adds `-C '<the call's scanRoot>'`. Claude Code may ask for the user's approval in that case, which the recipe calls expected.